Writing a handover note for a used-car marketplace, an engineer lists everything the PHP listing assistant depends on and gets stuck on one row: which revision of the Claude API do its requests actually run against? Nothing in the application code seems to choose one.

The answer comes from the installed release of the Anthropic PHP SDK. Every Claude API request carries an API version, and this SDK uses whichever version was current on the day its major version came out. The engineer therefore looks at the first number of the installed `anthropic-ai/sdk` release. If it is 1, requests use `2026-10-21`, since 1.0.0 was the first PHP SDK release to adopt that API version. A release older than 1.0.0 does not use `2026-10-21`.